**Specification: a pre-flight check for thinking settings in a Claude API gateway**

*Purpose.* An internal TypeScript gateway forwards calls to `client.messages.create` for several teams. The check described here inspects the `thinking` parameter, which configures extended thinking, and stops requests that the Claude API would reject with a 400.

*Rule 1: reject `budget_tokens` where it is gone.* `budget_tokens` is the fixed token allowance for thinking. It has been removed on Fable / Mythos 5/5.1/5.2, Opus 4.7+ and Sonnet 5+, and the API answers with a 400 when it is present. The gateway's error message tells the caller to send `thinking: { type: "adaptive" }`.

*Rule 2: apply the same rejection to Claude Haiku 5.5.* That model also returns a 400 for `budget_tokens`. Its sole thinking mode is adaptive, and since the mode is on by default, deleting the budget is enough.

*Rule 3: warn on Opus 4.6 and Sonnet 4.6.* Here the parameter is deprecated, which is a different status from removed. The gateway logs a deprecation notice that recommends adaptive thinking and does not treat the request as a Rule 1 violation.

*Rule 4: reject attempts to switch thinking off on always-on models.* For Claude Opus 5.6, Claude Sonnet 5.6 and Claude Opus 5.5, `thinking: { type: "disabled" }` fails with a 400 at each effort level, and a thinking budget fails as well. The check needs no effort lookup for these three models. Its message points the caller to `output_config.effort`, the control for how deeply they think:

```typescript
thinking: { type: "adaptive" },
output_config: { effort: "low" },
```